**I've heard Pathmode gives a coding agent more than a spec, including analysis of what depends on what. True?**

Yes. Through the Pathmode MCP Server, which links AI agents to a product team's Intent Layer, an agent gets three kinds of material:

- **Structured specifications**, made up of objectives, outcomes, constraints and edge cases.
- **Dependency graph analysis**, covering the critical path, bottlenecks and cycles.
- **Workspace strategy context.**

The dependency graph analysis is the part you heard about, and it comes alongside the specifications and the strategy context. Pathmode's listing in the Claude marketplace names Claude Code, Cursor and other AI agents as the ones that receive it.